**Questions and answers on CodeRabbit's agent orchestration system**

*Where is the system described?*
Anthropic covered it in "How CodeRabbit used Claude to build an agent orchestration system," published May 27, 2026 in the series "How startups build with Claude." CodeRabbit is an AI code review platform.

*What does it do?*
It is a layer built on Claude that stands between a coding request and the coding agent. Before any code is generated, it produces a structured coding plan for the team to review.

*Does it replace Plan Mode in Claude Code?*
No, according to David Loker, CodeRabbit's VP of AI. He called it "a higher level orchestration that happens before Claude Code." Its purpose is to aim Claude Code in a narrow and right direction, with whatever needs to be explicit spelled out and all assumptions visible.

*Which Claude models does it use?*
It draws on three tiers, which CodeRabbit matches to task complexity to optimize cost and latency. Opus runs the orchestration loop and the higher-level strategic work of understanding the problem and setting direction. Sonnet arranges that output into structured planning steps. Haiku takes narrowly scoped operations like context distillation and targeted tool use, where the question is specific enough for a smaller model.

*Why invest in planning when code is cheap to generate?*
CodeRabbit's working thesis is that planning quality determines output quality. The team also holds that the cheaper code generation becomes, the more it costs to move in the wrong direction.